**Lab exercise: show Claude's text as it arrives, then report output tokens**

*Goal.* Write a Python script that prints a reply from `claude-opus-5-6` live through the Claude API and ends with the number of tokens generated. Assume that `client` is a Python SDK client.

*Solution.*

```python
with client.messages.stream(
    model="claude-opus-5-6",
    max_tokens=64000,
    messages=[{"role": "user", "content": "Hello"}]
) as stream:
    for text in stream.text_stream:
        print(text, end="", flush=True)

    final_message = stream.get_final_message()
    print(final_message.usage.output_tokens)
```

*What to notice.*

- `stream.text_stream` yields the text of the reply piece by piece, and the loop prints each piece.
- `flush=True` belongs on every such `print`, so that tokens show up immediately.
- `get_final_message()` is called inside the `with` block, after the loop, and returns the full message.

*A tempting detour.* Students often append each fragment to a list and try to tally usage from events. Neither step is needed. Text, tool inputs and usage are all put together by the SDK and delivered through the final message.

*Where else usage appears.* At the event level, `message_delta` (the event for message-level updates) contains usage information. A script can therefore get token usage from that event or from `final_message.usage.output_tokens`, and the second path needs no event handling.

*Before reusing the script.* Choose a timeout that suits the application it will run in. Setting appropriate timeouts is a standing best practice for streaming code.